**Caching a mock interview**

In a job-interview rehearsal app on the Claude API, the system prompt holds a fixed scoring rubric and interviewer persona, while the dialogue lengthens with each answer. The developer hand-wrote logic that repositions prompt cache breakpoints, the markers for caching, after every turn, and it has become hard to maintain.

For multi-turn agents, a two-part combination is recommended:

1. Place one explicit breakpoint on the static system prefix, which here is the rubric and persona.
2. Use top-level automatic caching for the conversation tail, the growing run of questions and answers.

The second part applies only where automatic caching is available, so the developer confirms that for the app's setup before deleting the old logic. The system prefix must also stay unedited during the interview, because changing the system prompt mid-session invalidates the cache.